Marathon runners use a coaching chat for weeks, and every new message goes to Claude together with all earlier ones. The developer has been trimming old turns by hand to avoid reprocessing them.

Prompt caching in the Claude API handles growing conversations. On each request, put a breakpoint (a `cache_control` marker that ends a cacheable prefix) on the final content block of the most recently appended turn. With `-1` meaning the last item:

```json
messages[-1].content[-1].cache_control = {"type": "ephemeral"}
```

The next request begins with that same history, so it reuses the entire prior conversation. Breakpoints from earlier turns stay valid as read points, which means hits accumulate step by step as the chat lengthens.

Trimming works against this. Caching is a prefix match on exact bytes, so removing or rewriting an early turn invalidates everything that follows the change.